A bike-share operator keeps its help articles in a spreadsheet, and the developer currently dumps the rows into Claude's prompt as one long unlabeled paragraph. Where one article stops and the next begins is hard to see.

Grounding Claude with retrieval, meaning tying its answers to a fixed set of information, has a tidy pattern: format the articles as structured XML. A `<kb>` block holds `<entry>` elements, each with an `<id>`, a `<title>` and `<content>`. An instruction after the block tells Claude to consult it before anything else.

```text
<kb>
  <entry>
    <id>1</id>
    <title>Unlock a bike</title>
    <content>1. Open the app
2. Scan the code on the handlebar</content>
  </entry>
  <entry>
    <id>2</id>
    <title>End a ride</title>
    <content>1. Push the bike into a dock
2. Wait for the green light</content>
  </entry>
</kb>

When helping users, always check the knowledge base first.
```